**Q: Can I roll back a cloud Code session in Claude Desktop to an earlier message? I thought Rewind wasn't available there.**

It became available in Claude Desktop v1.30096.1, released 2026-08-13, which added Rewind to cloud sessions. There are three ways to reach it: the message menu, pressing Esc twice (Esc Esc), or this command:

```
/rewind
```

The same release fixed a related bug, in which rewound-away messages reappeared when a rewound cloud or Remote Control session was reopened. If you saw discarded messages come back after reopening one of those sessions, that version contained the fix.